**`delivery_health.traces`**

`delivery_health.traces` holds the most recent results of span deliveries to a Claude API telemetry destination, the OpenTelemetry endpoint that an organization registers. It has three fields. `last_error` describes the latest failed delivery and `last_error_at` gives its time; both are null until a delivery first fails. `last_success_at` is the time of the latest successful delivery and is null until one succeeds. A destination with neither a failure nor a success yet looks like this:

```json
"delivery_health": {
  "traces": {
    "last_error": null,
    "last_error_at": null,
    "last_success_at": null
  }
}
```